**Pricing from history in the proposal-builder skill**

Anthropic's small-business plugin, kept in the GitHub repository anthropics/knowledge-work-plugins, includes a skill named proposal-builder. Its pricing method reference gives Claude one governing rule: a price should come from what this particular business owner has actually charged. General estimates, industry averages and numbers that merely sound plausible are all ruled out. The reasoning concerns the owner's time. Someone who can see what a price was based on can sanity-check it in ten seconds. Faced with a number that appeared from nowhere, the same owner rebuilds the whole thing by hand, which is the work the skill was meant to remove.

The method has three steps. Claude first finds comparables, meaning past jobs similar enough to price from. It then builds the new price from a comparable, adjusting for differences and stating the arithmetic. Last, it checks the result against the owner's rate card, if one exists.

Comparables can come from several places. A connected ledger (MYOB, NetSuite, QuickBooks, Xero or Zoho Books) supplies invoices with line detail, which show what was actually billed. Past proposals in Drive or M365, an uploaded price list or rate card, and anything the owner pastes in also count. When no ledger is connected, Claude can use a payments connector (PayPal, Square or Stripe) and read its charge history by customer. That history holds totals only, so the owner has to supply the line arithmetic.

Three matches make a comparable good: type of work, rough scale and customer type. The method treats two or three comparables as plenty. A single one is described as thin, though it can be used when it is close.